# Worked example: answering a custom tool call in TypeScript (Claude Managed Agents)

Suppose a Claude Managed Agents (beta) session is processing hundreds of documents through a dynamic workflow run, and one of its threads calls a custom tool, which is a tool that your client executes. The call appears on the session stream as an `agent.custom_tool_use` event. The TypeScript SDK code below handles it, with `callTool` standing for your own function that returns text.

```typescript
const stream = await client.beta.sessions.events.stream(session.id);
await client.beta.sessions.events.send(session.id, {
  events: [{ type: "user.message", content: [{ type: "text", text: task }] }],
});
loop: for await (const event of stream) {
  switch (event.type) {
    case "agent.custom_tool_use": {
      if (event.evaluated_permission !== "allow") break;
      const result = await callTool(event.name, event.input);
      try {
        await client.beta.sessions.events.send(session.id, {
          events: [{
            type: "user.custom_tool_result",
            custom_tool_use_id: event.id,
            content: [{ type: "text", text: result }],
          }],
        });
      } catch (error) {
        if (!(error instanceof Anthropic.BadRequestError)) throw error;
        console.log(`Answer to ${event.name} refused: ${error.message}`);
      }
      break;
    }
    case "session.status_terminated":
      break loop;
  }
}
```

The handler begins with the permission: anything other than `"allow"` is skipped by this branch. An allowed call is executed from its `event.name` and `event.input`. The answer goes back through `events.send` as a `user.custom_tool_result`, matched to the call by copying `event.id` into `custom_tool_use_id`.

If the tool's answer arrives after the server archived the call's thread, the server can refuse it with a 400. The `catch` block logs that `Anthropic.BadRequestError` and carries on, and it rethrows every other kind of error.

Both kinds of `break` appear here. The plain one leaves the `switch` and reads the next event, and `break loop` exits the labeled `for await`. Run tracking and the `session.status_idle` case are omitted from this excerpt.